**Advisor tool edits and the history-editing check**

The history-editing check in the Claude API applies to requests whose edits invalidate thinking blocks already in the conversation. Three changes to the beta advisor tool (`advisor-tool-2026-03-01`) count as such edits to `tools`: removing it, changing its `model`, and changing its `caching`. On Claude Opus 5.6, Claude Sonnet 5.6, Claude Fable 5.2 and Claude Mythos 5.2, the check is enforced for every account, and the request returns a 400 unless `thinking.block_binding.prefix_mismatch_behavior` is `"drop_block"` (beta `thinking-binding-controls-2026-08-01`) on it and all later requests.